Every Friday, office manager Colin emails the directors of a commercial cleaning firm a short note on whether sales did better or worse than the week before. Pulling two sets of figures and lining them up takes him most of the morning.

A slash command in Windsor.ai for CRM, a plugin from the Claude marketplace, makes that same comparison:

```
/weekly-crm-summary
```

It sets the last 7 days in the customer relationship management (CRM) system against the 7 days before. Five measures are covered: new contacts, new deals, won deals, won revenue and open pipeline. Because both periods are 7 days long, Colin gets a like-for-like comparison on each of the five, which he can use as the basis of his Friday note.